**Letting a desktop agent run commands without typing into a terminal window**

*New to this! My computer use agent opens a terminal app and types commands by hand. Is there a special place to register extra tools for it?*

No separate mechanism exists for this: list the extra tools in the same `tools` array as the `computer_toolset_20260801` entry in your Claude API request. The bash tool and the text editor tool combine with computer use this way, and your own custom tool definitions are added in the same manner.

Watch two naming points. No other tool in that request may be named `computer`. A custom tool can share a name with one of the toolset's member actions, so identify computer actions by `"toolset_name": "computer"` on the `tool_use` block along with `name`.